While cleaning up a policy file for a regional bank's Claude Desktop deployment, an administrator finds an old switch for advanced file analysis in chats. Flipping it on a test laptop changes nothing.

The switch is the managed setting `chatAdvancedFileAnalysisEnabled`, and it no longer exists. Claude Desktop v19.56994.1 (2026-12-22, also covering 19.56994.0) removed it and marked the removal as a breaking change. The replacement is `desktopHome`.

The setting had stopped working before that release: versions from 4.16336.0 on have ignored it since December 17, 2026. This explains why the test laptop shows no effect even on a build older than v19.56994.1, provided it runs 4.16336.0 or later. The administrator deletes `chatAdvancedFileAnalysisEnabled` from the policy and configures `desktopHome` instead.